On a freshly installed Ubuntu server, Adaeze tries to compile a bot that will join her nonprofit's board meetings on Zoom. The build stops with errors mentioning XCB, which puzzles her, since the bot has no windows or screen.

According to the Zoom plugin's `meeting-sdk/linux` skill, XCB build errors with the Zoom Meeting SDK for Linux are caused by missing X11 libraries, and installing the libxcb packages fixes them. These packages are on the skill's list of development dependencies even though the SDK runs headless. For Ubuntu, the full dependency command is:

```bash
apt-get install -y build-essential cmake \
    libx11-xcb1 libxcb-xfixes0 libxcb-shape0 libxcb-shm0 \
    libxcb-randr0 libxcb-image0 libxcb-keysyms1 libxcb-xtest0 \
    libglib2.0-dev libcurl4-openssl-dev pulseaudio
```

On CentOS, the skill's `yum` list includes `libxcb-devel`, `xcb-util-image` and `xcb-util-keysyms`.